**Self-test: coding tools and app builders in Powered by Claude**

Powered by Claude is a curated list on claude.com of businesses that use Claude "to build better, faster, and safer." All eight products below carry its Coding tools tag. Name the product that matches each description.

1. An AI-powered code editor built by Anysphere.
2. A platform that mixes AI with visual development so anyone can launch web and mobile apps without code.
3. An autonomous AI software engineer able to write, run and test code.
4. A tool that creates apps and websites through AI chat.
5. A company building software development agents that automate coding tasks.
6. A conversational coding platform that turns plain English into production-ready apps, covering mobile, web, design, AI, backend, databases, auth, hosting and payments.
7. A provider of AI-powered coding assistance and development tools.
8. A platform that lets organizations rapidly build secure, AI-powered web applications.

**Answers**

1. The Anysphere editor is Cursor.
2. The no-code visual platform is Bubble.
3. The autonomous engineer is Devin.
4. The chat-based app and website creator is Bolt.new.
5. The agent builder is Factory.
6. The plain-English platform is Anything, which also carries the Creative content tag.
7. The coding assistance provider is Augment Code.
8. The platform for organizations' web applications is Base44.

The odd-numbered products (Cursor, Devin, Factory and Augment Code) support software development work, and the even-numbered ones (Bubble, Bolt.new, Anything and Base44) are app-building platforms.